Chat logs, subagent prompts, copy-paste buffers and possibly other users' screens can all come to hold a Model Context Protocol (MCP) state handle such as a `basket_id`, because handles appear in tool results. Session IDs did not reach those places. The surface of exposure differs, but the class of vulnerability is not new. This handle exposure is the chief security consideration raised by SEP-2567, the sessionless MCP proposal created on 2026-03-11.